Sana is a developer at a logistics startup whose product calls Claude from its own backend. She has written a set of reusable instructions for her company's shipment summaries and wonders whether such packages work outside the chat app and the coding tool.

They do. According to the README of the anthropics/skills repository, developers can use Anthropic's pre-built skills, and upload custom skills, via the Claude API. Skills are folders of instructions, scripts and resources that Claude loads dynamically to improve performance on specialized tasks, so both the ones Anthropic provides and the one Sana writes are options for her backend.

For the details, the README points to the Skills API Quickstart at `https://docs.claude.com/en/api/skills-guide#creating-a-skill`. Sana would package her shipment instructions as a folder with a `SKILL.md` file and follow that guide to upload it.